Planning next quarter's work, the developer of a music-licensing catalog proposes describing thousands of tracks in a single bulk submission instead of one call at a time. A quick trial fails at the first step with `403 permission_error` and no error code.

The catalog uses linked billing, the Claude API beta that charges requests to a customer's Claude organization, and Anthropic has limited the company's organization to billing customers. An organization under that limit can't pay for requests itself, and it can't use Message Batches: the call that creates a batch is refused with this 403.

The usual advice for batches, to send them billed to your own organization, doesn't work under this limit. The plan has to leave Message Batches out and send the track descriptions as requests that the customers pay for.